Shortly after getting a finished laptop comparison, an office manager hears from a coworker about a fifth model worth considering. He assumes the whole table has to be rebuilt from scratch.

It does not. Claude in Chrome, the browser extension for paid plan subscribers that drafted his comparison in a Google Doc, can add a newly found product to that existing document and update the comparison without starting over. The research can therefore grow as more candidates turn up.

He continues the same conversation with Claude, makes the new product page accessible in his browser, stays logged into Google Docs, and sends a follow-up: "I just found one more laptop option. Can you add it to the doc and update the comparison?" Claude adds the fifth laptop to the document he already has.